The pivot-fact section of a `deposition-prep` outline is the sequence of questions that establishes or undermines the fact the case turns on. The skill, part of the litigation-legal plugin in Anthropic's claude-for-legal repository, calls it the most carefully constructed section. Its question form follows the witness posture identified earlier: tight closed leading questions for an adverse witness, controlled open questions for a friendly one, and a mix for a neutral one. Claude is told not to default to one pattern.